Discover is the staging phase of the `openshell-policy` quickstart (anthropics/claude-quickstarts), and its question is "What does this agent need?" Proposals are on. A blocked agent proposes a rule, which is approved only when the policy with the rule added still proves inside the ceiling, the signed maximum of network access; this is called grow. Promote and shrink convert what sessions used, and what they stopped using, into a `policy.yaml` diff for a person to read and merge. Promoted policies must prove inside the ceiling, and shrunk ones inside the previous policy as well.